**"GitHub isn't connected to your Claude account" in Claude Code**

Claude Code shows this error and refuses the launch when you start a cloud session from your local repository, for example with `/autofix-pr`. It has two possible causes: no GitHub account is connected to your Claude account, or a connection existed and has expired. The full text is:

```text
GitHub isn't connected to your Claude account, so this repository can't be cloned in the cloud. Run /web-setup to connect with your GitHub CLI login, or connect on the web at https://claude.ai/connect-github
```